Payback periods of 6.3, 3.2 and 2.0 years result when a $909,000 first-year hiring investment is divided by annual impacts of $144K (conservative), $288K (moderate) and $444K (optimistic). The cases draw on three revenue scenarios, namely faster product development, reduced technical debt and quality gains that cut churn, and they sit beside a capacity estimate that rates senior engineers at 1.5x the productivity of juniors. These invented figures for TechStart Inc form the ROI analysis in `hiring_decision.md`, a sample report in Anthropic's claude-cookbooks repository.